**My team merges code all day. Will Claude Security's results go stale unless someone remembers to start another scan?**

No one has to remember. Claude Security, which is in beta for users on Enterprise plans, includes Continuous Scanning: when new commits land, it runs an efficient scan and surfaces any new findings (the vulnerabilities it reports) so that you can remediate them quickly. This complements the Deep Scan, the deep baseline scan that Claude runs after you create a project and connect its repositories. The Deep Scan establishes where the codebase stands, and Continuous Scanning is triggered by the arrival of new commits.